`entitiesType` is a value that `availableReportTypes` returns for each report in the TRES MCP GraphQL API, and it decides which export mutation to call. The tres-report-advisor skill in the TRES Finance plugin for Claude Code gives this mapping:

- `ASSETS` / `BALANCE` / `HISTORICAL_BALANCE` -> `organizationBalance` export
- `LEDGER` -> `transaction` export (supports `timestamp_Gte` / `timestamp_Lte`)
- `ACCOUNTS` / `GENERAL` -> `internalAccount` export

Six `entitiesType` values thus lead to three exports.